**Q: My Outcomes grader in Claude Managed Agents passes every first draft. Is there a strictness setting I missed?**

The rubric is the only lever you have on the grader, so the fix is in its wording. A grader that approves everything is the default failure mode of Outcomes (Managed Agents beta), according to the Claude Cookbook Outcomes guide (May 3, 2026), whose example defaults to `claude-sonnet-5-5`. A criterion like "check that the brief covers demand charges" lets the grader skim, spot a paragraph and confirm it without opening a source. Most first drafts pass that way and the revision loop never runs. Telling it to find that part of the brief and "confirm it states a $/kW figure or a % of operating cost" forces it to produce evidence.